**Q: Google managed versus Anthropic managed on Google Cloud: does one of them lose models for effort changes during a conversation?**

Neither does. Claude Models on Google Cloud (Anthropic managed) and Claude Models on Google Cloud (Google managed) have identical coverage for per-message effort, the Messages API beta that changes the effort level of later turns with a `system` message. Microsoft Foundry (hosted on Anthropic) matches them, and all three match the Claude API. The ten shared models are Claude Fable 5.2, Mythos 5.2, Fable 5.1, Mythos 5.1, Opus 5.6, Opus 5.5, Opus 5, Sonnet 5.6, Sonnet 5.5 and Haiku 5.5. The feature is beta on each platform and needs `mid-conversation-output-config-2026-07-01`. Don't extend this to Microsoft Foundry (hosted on Azure), which has a shorter list of five models.